`client.skills.versions.create` and `client.skills.versions.list` work with the versions of one skill in the Anthropic Python SDK. Each takes `skill_id` as its first argument, followed by keyword parameters. `create` sends POST `/v1/skills/{skill_id}/versions` and returns a `SkillVersion`, while `list` sends GET to the same path and returns `SyncPageCursor[SkillVersion]`.

```python
version = client.skills.versions.create(skill_id, **params)  # SkillVersion
page = client.skills.versions.list(skill_id, **params)       # SyncPageCursor[SkillVersion]
```